# Worked example: three `setMcpServers()` calls in one session (TypeScript Agent SDK)

An application runs outside a cloud session. It starts with a stdio MCP server, `files`, in the `mcpServers` option. The project's `.mcp.json`, an MCP installation scope, defines a server named `tickets`. Each call below returns an `McpSetServersResult`, and every connection succeeds.

**Call 1 names two HTTP servers, `search` and `tickets`.**

```typescript
{ added: ["search", "tickets"], removed: [], errors: {} }
```

No earlier call added either one, so Claude Code adds both. Under the name `tickets`, the session now uses the application's tools rather than those of the `.mcp.json` server. Before Claude Code v2.1.305, a plugin reload by the app could cause Claude Code to disconnect the application's server and connect the installation-scope one.

The call doesn't mention `files`, yet it keeps running, because stdio, HTTP and SSE servers from the `mcpServers` option survive omission. So do servers from settings files and from plugins.

**Call 2 names `search` with a changed config and `tickets` with an identical one.**

```typescript
{ added: ["search"], removed: [], errors: {} }
```

Claude Code reconnects `search` with the new config and reports it under `added` only. `tickets` holds on to its connection and tools and shows up in neither list.

**Call 3 names only `tickets`, again unchanged.**

```typescript
{ added: [], removed: ["search"], errors: {} }
```

`search` came from an earlier `setMcpServers()` call, so omitting it disconnects it. An in-process SDK server left out of the call would have been disconnected and listed in `removed` too. `files` is still running and still unlisted.